After every function result, a wedding-venue matchmaker sends Claude an extra message: "Stop and consider what this means before you continue." The developer added it so that a booked-out barn or an over-budget quote would change the next search.

The Claude API already has this behavior under the name interleaved thinking. Claude thinks between tool calls and reasons about each tool result before taking its next step. How it gets switched on depends on the thinking mode:

- **Adaptive thinking**, `thinking: {"type": "adaptive"}`, where Claude determines when and how much to think: interleaving is automatic. Claude Sonnet 5.6 (`claude-sonnet-5-6`) always uses this mode, so no header is needed.
- **Manual extended thinking**, the legacy `thinking: {"type": "enabled", "budget_tokens": N}`: the request needs the beta header `interleaved-thinking-2025-05-14`. It works on Claude Sonnet 4.6 (deprecated there), Claude Opus 4.5, Claude Sonnet 4.5 and Claude Haiku 4.5.

On Claude Opus 4.6, only adaptive thinking interleaves.